**Q: Claude on Google Vertex AI from Node. What do I install, and what do I import?**

Install the Anthropic SDK for Google Vertex, the TypeScript/JavaScript library for reaching the Claude API through Google Vertex AI:

```sh
npm install @anthropic-ai/vertex-sdk
```

The client class is called `AnthropicVertex`, and it comes in as a named import:

```js
import { AnthropicVertex } from '@anthropic-ai/vertex-sdk';

const client = new AnthropicVertex();
```

Keep the curly braces around `AnthropicVertex` as shown. The package name and the class name put the words differently: you install `vertex-sdk` under the `@anthropic-ai` scope, and you instantiate `AnthropicVertex`. For Node.js, version 18 LTS or later (non-EOL) is supported.